Someone who wants to learn how experienced Claude users verify Claude's output can draw on interviews with 129 Claude Academy participants, most of whom were daily Claude users of at least six months. Because that group uses Claude far more than the general population does, its stories show good practice but cannot be read as prevalence figures for Claude users overall. Anthropic gathered them using Anthropic Interviewer and published the findings on Claude Academy as the Education Report titled "How people check Claude's work."